# How to display MCP prompts in a client interface

These steps are for a client that shows users the prompts returned by `prompts/list` under Model Context Protocol (MCP) version 2026-07-28.

1. **Plan for sparse entries.** Each `Prompt` object represents a prompt or prompt template that the server offers, and `name` is its only guaranteed field. Any of `title`, `description`, `arguments` (an array of `PromptArgument` for templating), `icons` (an array of `Icon`) and `_meta` (a `MetaObject`) can be absent.

2. **Pick the label.** Show `title` when it exists, since it is written for UI and end-user contexts and meant to be easily understood by people. The `name` serves programmatic or logical use, and it becomes the display text only when no `title` was given. In TypeScript:

   ```ts
   const label = prompt.title ?? prompt.name;
   ```

3. **Keep tool labels separate.** The fallback above does not carry over unchanged to `Tool` objects. For a tool without a `title`, `annotations.title` should win over `name` if it is present.

4. **Decide whether to draw icons.** The `icons` field is a set of sized images that the client can display. A client that supports rendering icons takes on these format obligations:
   - It MUST handle at least `image/png` and `image/jpeg` (along with `image/jpg`).
   - It SHOULD also handle `image/svg+xml` and `image/webp`.

5. **Handle SVG with care.** Images of type `image/svg+xml` are scalable, but they require security precautions.